**Q: I send a command right after joining my Zoom Video SDK session on Linux, and nobody receives it. My guess is that I'm sending too early. Does that sound plausible?**

A: Yes, that matches the Zoom plugin's troubleshooting notes for the Linux command channel. They give one cause for commands not being received: the channel is not connected yet. Calling `joinSession()` connects the channel automatically, but it is ready only once the delegate callback `onCommandChannelConnectResult(true)` fires. The fix is to wait for that callback and send afterward, for example from inside the success branch:

```cpp
void onCommandChannelConnectResult(bool isSuccess) override {
    if (isSuccess) {
        // NOW safe to send commands
    }
}
```